**We'd like to disable MCP for agents across our whole organization instead of editing every agent. Is there a switch, and does it exist on Bedrock too?**

There is a switch, with one platform exception. An organization admin can turn off the MCP connector from the Claude Console. The MCP connector is the Claude Managed Agents (beta) feature that links agents to Model Context Protocol (MCP) servers for external tools and data sources.

Amazon Bedrock doesn't offer this Console setting, so you can't use it there.

Expect visible effects once the connector is off: for instance, creating a session for an agent that has MCP servers fails, and existing sessions keep going without their MCP tools.